After switching which provider serves inference for a translation bureau's glossary agent, the developer left the previous provider's options in the settings, assuming that unused lines would be ignored. The server now fails at startup.

Self-hosted Claude Managed Agents doesn't ignore such leftovers. In its configuration reference, some settings carry a label like "`bedrock` only". The label means that the setting works with just that one choice, and labels of the same kind exist for providers, stores, and secret managers. Setting one of these while a different provider, store, or secret manager is in use keeps the server from starting.

To recover, the developer goes through the settings that are currently set, checks each against its label in the reference, and removes those tied to a provider that's no longer selected. The same pass is needed whenever the store or the secret manager changes.